**Question:** So I kicked off a research job with Claude in Chrome and now an urgent email just landed. If I hop over to my inbox tab, does the whole thing stop? And how would I even know when it finishes?

**Answer:** Go answer the email. Claude in Chrome, the Claude extension for paid plan users of the Chrome browser, continues working when you switch tabs, and it will keep gathering information as long as Chrome is open. The condition to remember is that Chrome must stay open. To find out what's happening without checking back, turn on notifications. Claude then pings you in two situations: when it needs your permission for something, and when the task is complete.